Brand24 is an app listed in the Claude marketplace, where its tagline reads "Analyze online discussions". The app brings a user's Brand24 data into Claude so that social listening insights, meaning insights about online conversations and mentions, can be reached through ordinary chat. A user asks Claude a question, and the answer is based on that user's own Brand24 data. The listing describes this as bringing Brand24 insights directly into Claude.